Polite reminders haven't stopped a sales team from choosing the most token-hungry model for routine emails, so Beatriz, who administers Claude Enterprise, wants the option gone for them alone.

Model access restrictions work at two levels. At the organization level (Organization settings > Models), each model is enabled or disabled for everyone, including Owners and Admins, and disabling one removes it from every picker org-wide. At the custom role level (Organization settings > Roles > select a role > Models tab), each role grants members on Custom roles a subset of the org-enabled models. Beatriz needs the role level.

A role can't grant a model the org has disabled, because the org setting is always the ceiling. Restrictions are enforced across most products, including chat, Claude Cowork, and Claude Code (CLI 2.1.199 or later). Claude in Chrome and Claude Security don't support them yet.